**Which releases keep auto mode working after February 16, 2027**

Someone who wants auto mode to remain available in Anthropic's Claude products past February 16, 2027 has two version numbers to meet before then. That is the day when server-side safety checks become mandatory for auto mode and client-side checks cease to work. According to the notice Anthropic published on December 18, 2026, the required updates are 19.9903.1 or later for Claude Desktop and 2.1.345 or later for Claude Code.